`max_items` is an optional Number argument of `anthropic_beta_claude_tag_slack_channels`, the Anthropic Terraform provider's data source for listing the Claude Tag channels of a Slack workspace. It sets the maximum number of items to fetch. If it is unset or set to 0, all items are fetched, so 0 means no limit and not an empty list. The example below fetches at most 10 channels.

```hcl
data "anthropic_beta_claude_tag_slack_channels" "example" {
  slack_workspace_id = "T0123ABCD"
  max_items          = 10
}
```